**Q: I've built on Claude for a while and always assumed reasoning depth was something developers have no say in. Is that still how Anthropic frames it?**

No. The description of "The thinking lever," a session at Anthropic's Code w/ Claude 2026 event, treats the amount of reasoning as a choice that developers make. In its words, "Adaptive thinking and effort controls give developers a new decision: how much should Claude reason for a given task?"

The description names two sources of that decision, adaptive thinking and effort controls, and it poses the question at the level of the individual task. According to the same description, the session covers thinking budgets and effort levels, along with the cost, latency, and quality tradeoffs involved.